A US winery ages its product for a long time before selling it, and the part-time CFO is unsure which holdings and debts count as short-term and in what order to list what the business owns.

The balance sheet reference (ASC 210 / IAS 1) in the financial-statements skill, part of Anthropic's finance plugin, says to distinguish current from non-current assets and liabilities. Current means expected to be realized, consumed or settled within 12 months, or within the operating cycle if that is longer. If the winery's operating cycle runs past 12 months, the longer cycle is the period that applies.

On ordering, the skill says to present assets in order of liquidity, most liquid first, and calls this standard US practice. Its reference format starts current assets with cash and cash equivalents, followed by short-term investments, accounts receivable (net) and inventory.